**Questions and answers on Zoom Team Chat message and file scopes**

*Where does the Zoom plugin for Claude record which scope an endpoint uses?*
The mapping of Zoom API endpoints to granular OAuth scopes is in `skills/oauth/references/granular-scopes.md`. The plugin lives under `partner-built/zoom-plugin` in the knowledge-work-plugins repository that Anthropic publishes on GitHub.

*How is a Team Chat scope structured?*
It follows `team_chat:<action>:<resource>`, where the action is one of four words: read, write, update or delete. Many endpoints list two strings, the plain scope and a variant with `:admin` at the end.

*Is there a special scope for forwarded messages?*
There is not. Getting a forwarded message uses `team_chat:read:user_message`, the same scope as getting an ordinary message.

*Does that same string appear for listing a user's messages?*
Listing has a different scope, `team_chat:read:list_user_messages`. The remaining basic operations keep the `user_message` resource: `team_chat:write:user_message` sends, `team_chat:update:user_message` updates and `team_chat:delete:user_message` deletes. Each of these message scopes has an `:admin` variant.

*Do sending a file and uploading a file share a scope?*
They are listed separately. Uploading a chat file needs `team_chat:write:files`, and sending a chat file needs `team_chat:write:message_files`.

*Which scopes cover an existing file?*
Getting file info uses `team_chat:read:file`, and deleting a chat file uses `team_chat:delete:file`. The resource is singular in these two strings and plural in the upload scope. All four file scopes are also available with `:admin`.